**Getting a `.reg` file from Group Policy or Intune for the admin console**

An administrator whose Windows Claude Desktop settings come from Group Policy or Intune can produce a `.reg` file for the Enterprise Admin Console on any device carrying the policy. Because the result stores all values as plain text, credentials included, it should be deleted once uploaded. Open Command Prompt in a folder not synced to a cloud drive and run:

```bat
reg export HKLM\SOFTWARE\Policies\Claude claude-policy.reg /y
```

When this produces no `claude-policy.reg`, or the console finds no settings in it, rerun it with `HKCU` in place of `HKLM`.